**`web_search` versus `web_fetch` in the Claude Messages API**

`web_search`, the web search tool on `/v1/messages`, returns real-time search results in the API response. It is eligible for zero data retention (ZDR, covering Legacy ZDR and the beta Enterprise Frontier Safeguards ZDR) and for HIPAA readiness. `web_fetch`, the web fetch tool, is eligible for ZDR only.

Version matters for both. From `web_search_20260209` onward, search loses ZDR and HIPAA eligibility by default, and from `web_fetch_20260209` onward, fetch loses ZDR eligibility. Dynamic filtering is the cause, and setting this on the tool turns it off:

```json
"allowed_callers": ["direct"]
```